Preserved thinking appears among the reference topics that Anthropic lists for Claude Sonnet 5.6, a model whose adaptive thinking is always on. The topic concerns thinking blocks, the content blocks that carry the model's thinking, when a client returns them to the Claude API in a later request. Its warning is specific: if earlier turns of the conversation have been edited and thinking blocks are sent back, the API can respond with a 400 error. The explanation lives at https://platform.claude.com/docs/en/build-with-claude/preserved-thinking.